**`kubectl rollout restart` after certificate renewal**

Two `kubectl rollout restart` commands finish the renewal of the egress gateway certificate in self-hosted Claude Managed Agents on Kubernetes. The egress gateway is the proxy that stands between sandboxes and the internet. The first command restarts the servers, selected by label in the `cma-server` namespace. The second restarts the gateway's `cma-egress` deployment in the `cma` namespace.

```bash
kubectl -n cma-server rollout restart deployment -l anthropic.com/role=server
kubectl -n cma rollout restart deployment/cma-egress
```